Priya runs IT for a logistics company on a Claude Enterprise plan. She has noticed that dispatchers who use Claude every day seem to stay signed in for weeks, and she wants everyone to authenticate again on a regular schedule. Her first idea is a monthly email asking staff to sign out.

Claude's session duration controls do this without the email. The setting, labeled Shortened session length, defines a maximum session length for every user in the organization. Once it is on, people must sign in again when the chosen period ends, and active use does not exempt them: a dispatcher who works in Claude daily is still asked to sign in.

On Enterprise plans, Owners, Primary Owners, and members whose custom role has Identity & Access set to "Can manage" can use the setting. Console Admins have it as well.